**My MCP server sometimes returns plain text and sometimes an embedded resource with text in it. What should each become when my Python client forwards it to Claude?**

Both become Messages API text blocks. In the Python "Build an MCP client" tutorial, the `tool_result_content` function turns a `TextContent` block into a text block with `block.text`. An `EmbeddedResource` whose `resource` is a `TextResourceContents` becomes a text block with `block.resource.text`.

```python
from mcp_types import EmbeddedResource, TextContent, TextResourceContents

content: list[dict] = []
for block in result.content:
    if isinstance(block, TextContent):
        content.append({"type": "text", "text": block.text})
    elif isinstance(block, EmbeddedResource) and isinstance(block.resource, TextResourceContents):
        content.append({"type": "text", "text": block.resource.text})
```

Here `result` is the `CallToolResult` from a tool call. The second check matters: only text resources are unwrapped this way, and the tutorial gives any other embedded resource a placeholder text block instead.